**Q: When I run something through Anthropic Sandbox Runtime on Windows, is it still running as me?**

No. In the alpha Windows support of Anthropic Sandbox Runtime (srt), the sandboxed command runs as a dedicated local account named `srt-sandbox`, not as the user who called it. The launch is done in two hops by `srt-win.exe`, a helper bundled with the npm package. In the first hop, the broker calls `CreateProcessWithLogonW` to start a runner process as `srt-sandbox`. In the second hop, that runner spawns your target command under a restricted token and inside a job object. The `srt-sandbox` account itself is created beforehand by the one-time elevated `windows-install` step.